# Is the itinerary broken, or did nobody look?

Two ordinary itinerary documents are uploaded to Claude at a travel agency. The agency's screening service sees a classification on the first and nothing usable on the second, and its developer starts inspecting the second for corruption.

The file frame answers faster. With Inference hooks (Claude Enterprise only) and file checks (beta), the AI security server that returns allow or deny gets this inside `file`:

```json
"sensitivity_labels": { "type": "not_checked", "reason": "time_limit" }
```

`not_checked` means Anthropic didn't read the Microsoft Purview labels or the read didn't finish. `time_limit` reflects the 1 second Anthropic waits for labels. `failed` covers a read that failed, was skipped, or couldn't be relied on. `not_supported` means the upload route doesn't read labels, and `null` appears when nothing else fits. Problems lying in the file get `unreadable` instead. The second itinerary may still carry a label.